**Reading a turn error in an Auto mode check test**

A turn that fails with an error while you test Auto mode checks on an LLM gateway can be traced in Claude Desktop's diagnostic report. Export the report right away, even though the turn failed, and open `cli-diagnostics-log.txt`. An error on the very request that asked the provider for its review leaves a recognizable pattern: among entries later than the test's start time, the event `cli_api_auto_mode_server_check` has a `requested` line and nothing else. Because a session writes each kind of line only once, repeat the test in a new session.